**Q: Assembled Assist with Claude: headline results?**

Anthropic's case study of Assembled, the support operations platform, reports four outcome figures for Assembled Assist, its Claude-powered AI agent and copilot:

- Customer satisfaction rose by 20% while support spend decreased.
- Escalations fell by over 50%.
- Cases solved per hour improved by more than 30%.
- Over 50% of cases were automated while customer satisfaction stayed at 90%+.

The case study lists these as overall results for Assist with Claude and gives separate figures for individual customers such as Thrasio and Honeylove.